**Q: I added the node firewall rules on my Claude Managed Agents sandbox nodes and DNS stopped working. Can I just accept all traffic to the DNS address?**

```sh
for tables in iptables ip6tables; do
  $tables -w -t mangle -I PREROUTING 1 -i eni+ -m addrtype --dst-type LOCAL -m conntrack --ctstate NEW -j DROP
  $tables -w -I INPUT 1 -i eni+ -m conntrack --ctstate NEW -j DROP
done
```

Don't: a rule that accepts an address on every port opens the kubelet too. Each rule must name one address, one protocol and one port.

Exceptions are needed in two cases, where the node holds an address sandboxes use. Insert `-j ACCEPT` rules ahead of each of the two DROP rules. With NodeLocal DNSCache, accept the cache's address on port 53, for UDP and for TCP. With kube-proxy in IPVS mode, accept the cluster DNS Service's address on port 53, the `cma-dispatcher` Service's address on TCP port 8443, and an in-cluster server on its Service's address and port.